# Decision guide: MCP Inspector CLI or mcpdo?

Two clients can drive a Model Context Protocol (MCP) server from a shell, and they differ in how long the connection lasts. The MCP Inspector CLI (`mcp-inspector --cli`) opens a connection, invokes the single request given by `--method`, prints the result, and exits. The mcpdo connection client connects once and holds the connection open between commands.

**You need one answer from the server.** Use the Inspector CLI. A CI step, a shell one-liner, or a coding agent checking the edit it just made to a server all match the connect, request, print, exit pattern.

**You have several commands for the same server.** mcpdo fits better, since it reuses one connection where the Inspector CLI would connect again on each run.

**The flow spans a session.** Tasks, subscriptions and elicitation all stretch across one session, which points to mcpdo.

**You want a live stream.** The Inspector CLI refuses methods that exist only as streams or within a session, `logging/tail` and `events/stream` among them. A process that exits has no way to keep a stream open.

**You want events, but a snapshot is enough.** The Inspector CLI handles this with two one-shot methods. `events/list` needs no extra flags and returns every event type, across all pages. `events/poll` polls one event type once; it requires `--event-name` and optionally takes `--event-arg` and `--cursor`.

```bash
mcp-inspector --cli node build/index.js --method events/list
mcp-inspector --cli node build/index.js --method events/poll --event-name "$EVENT_NAME"
```